Helena fixed a failing test by hand in another terminal window, yet Claude Code still treats her condition as unmet. She had set it like this:

```text
/goal all tests in test/auth pass and the lint step is clean
```

She assumed that the model checking the condition would run the tests itself or open the files to confirm.

The `/goal` evaluator, the model that judges the condition after each turn, does not call tools. It receives the condition and the conversation so far, so it can only judge what Claude has already surfaced in that conversation. A passing run in a separate window is invisible to it.

Helena's remedy is to have Claude run the tests and the lint step so that the results appear in the conversation. The evaluator then has evidence to rule on. Conditions that Claude can demonstrate through its own output suit this design.